**SSH session in Claude Desktop: whose managed settings count, my laptop's or the server's?**

Both matter, for different keys. In a Claude Desktop SSH session, Claude Code runs on the remote machine, and the session reads the managed settings file from that remote host unless a higher-ranked source takes priority.

The Desktop app itself reads four keys on the local machine:

- `sshConfigs`, which pre-configures SSH connections in the environment selector
- `sshHostAllowlist`, which restricts the hosts that SSH sessions can use
- `disableSshSavedPasswords`, which stops Desktop from offering to remember SSH passwords and from using saved ones
- `disableDesktopLocalSessions`, which turns off Code sessions that run on the device

Deliver these four to the user's side. If you use server-managed settings, set the last three both there and on the computer.